**Anatomy of a `user.custom_tool_result` hash (Anthropic Ruby SDK)**

`user.custom_tool_result` reports what a permitted custom tool produced in a Claude Managed Agents (beta) session. The hash has three keys. `type` names the event, `custom_tool_use_id` repeats the `sevt_...` id of the `agent.custom_tool_use` event being answered, and `content` is an array of blocks with the output.

```ruby
client.beta.sessions.events.send_(
  session.id,
  events: [{
    type: "user.custom_tool_result",
    custom_tool_use_id: "sevt_abc123",
    content: [{type: "text", text: "All 42 tests passed."}]
  }]
)
```

Check `evaluated_permission` beforehand: an `ask` call is confirmed before the tool runs, and a `deny` call is neither run nor answered.